A two-person nonprofit tech team runs a text help desk on the Claude API and watches every cent. They can accept a slightly longer wait if the bill shrinks. For a chat agent under a cost constraint, the Claude latency optimization cookbook (November 2, 2026) suggests Sonnet 5.5 at medium effort with prefetch, a loop change that saves the agent its first lookup. The cookbook describes it as costing about a third as much as its fastest pick, Opus 5.5 at low effort with fast mode, prefetch and bigger pages: $0.0162 per task versus $0.0557. On its eval the Sonnet 5.5 setting scored 97.1%, above the 95% quality bar. The trade was time, about 1.6 seconds at p50, with a median task of 3.9s compared with 2.3s. These figures came from one eval, and latency varies with service conditions.